AWS SigV4, the AWS request-signing scheme, is how a curl call to the beta Managed Agents Update Session operation authenticates on Claude Platform on AWS. Two options do the work:

```bash
--aws-sigv4 "aws:amz:$AWS_REGION:aws-external-anthropic" \
--user "$AWS_ACCESS_KEY_ID:$AWS_SECRET_ACCESS_KEY"
```

The first gives the signing string with region and service name, and the second supplies the AWS access key ID and secret access key joined by a colon. They take the place of the `Authorization: Bearer $ANTHROPIC_API_KEY` header sent in the call to `api.anthropic.com`.